**Q: I found a `claude_insights_attribution_setting_updated` record where both values are identical. Is that a logging bug?**

It's expected. A Smart Report is an aggregate analysis of an organization's usage over a date range, and it has a rendering that attributes findings to individual, identified members. An organization setting controls whether Smart Reports may be opened in that rendering, and when the setting is off, no member can open it. The Compliance API's `GET /v1/compliance/activities` feed records `claude_insights_attribution_setting_updated` when an organization admin sets it. Every write is logged, including one that saves the value the setting already had, and in that case the record's two values are equal. Compare the two values to find the writes that really changed the setting.